After separate quality filtering, a stem cell lab's technician holds two files from one experiment, one with RNA data and one with ATAC data, and they no longer contain the same number of cells. He needs them to line up before modeling.

The scvi-tools troubleshooting guide in Anthropic's Bio-Research plugin covers this under MultiVI, as different cell counts between modalities (the two data types, RNA and ATAC). Its instruction is to ensure the same cells in the same order. The code takes the intersection of the cell names (`obs_names`) of `adata_rna` and `adata_atac`, then subsets both objects to that shared list. Cells present in only one file are dropped, and because both objects are indexed by `common_cells`, their rows match.

```python
common_cells = adata_rna.obs_names.intersection(adata_atac.obs_names)
adata_rna = adata_rna[common_cells].copy()
adata_atac = adata_atac[common_cells].copy()
```